**Sessions failing on runners that never touch the proxy**

In a self-hosted environment, Claude Code sessions can start failing on a runner that sends nothing through the self-hosted Agent Proxy (public beta). One cause is an outdated Claude Code version combined with a change made for the whole environment. To avoid it, bring every runner in the environment up to date, whether it points at the proxy or not, before making that change, which is issuing the environment's Agent Proxy key.